**Q: Our alerts parse the error text in `reason` on the Claude add-in's skill failure logs, and they stopped matching. Also, does a failed skill vanish for users right away?**

Earlier versions of the Claude for M365 add-in sent the error's text in `reason`. It now holds one of a fixed set of values, such as `http_error` or `sha256_mismatch`, so match on those. For each bootstrap skill that fails, the add-in sends the warning record `Bootstrap skill failed to load` to your OpenTelemetry collector. The record doesn't name the skill.

On these third-party deployments, a failing skill keeps the copy the pane already had until a later load succeeds. That copy lives only in memory: if the pane reloads while the file still fails, the skill is missing until it loads.